`claude_code_key_creator_not_member` and `organization_on_hold` are the two specific error codes listed for the Cancel a Message Batch endpoint of the Claude API, `POST /v1/messages/batches/{message_batch_id}/cancel`. Both come with HTTP status 400, and each appears in the response body as the value of `error.details.error_code`. Like any method of the API, the endpoint can also return the general HTTP errors.